**Q: If someone in our Claude Enterprise org ends up with two custom roles through different groups, does one role override the other? I'm worried a role that only has Cowork would wipe out everything else.**

It won't. Permissions from custom roles in Claude Enterprise are additive, so a base role and an additive role stack cleanly with no conflict. Suppose a member has "Standard Access" (web search, memory, projects) from an "All Users" group and "Cowork Enabled" (Cowork only) from a second group. That member gets all four features. Limits outside the roles still hold: a capability managed by role-based access control must also be on at the organization level, and on dual-seat plans roles don't override seat restrictions.